**Agentic workflows for multi-step legal tasks**

Handling legal tasks of several steps from start to finish is the aim of agentic workflows that a law firm said it is developing jointly with Anthropic. The firm expects this to give its clients "faster, more precise and more scalable legal services." That firm is Freshfields, which also described Claude's capabilities as having become essential to the proprietary AI-powered solutions it builds.